Claude may tell the user that the tests are running and then stop, calling no tool at all. With async tools on the Claude Messages API this is normal, and a program that exits here abandons the running call. Save the response in `messages`, wait for the background work, put its final result in a new `user` message and make another request. Leave the loop only when the wait yields nothing. Bound that wait with an idle limit that exceeds your slowest tool's duration, named `MAX_IDLE_SECONDS` in Anthropic's Python example.

```python
MAX_IDLE_SECONDS = 1800  # longer than the slowest tool takes
```